How does the program know that Claude has finished talking? A developer writing a houseplant-care advisor in Rust planned to watch the text for a closing phrase and break out of the loop on seeing it.

No such trick is needed with a stream from the Claude API Rust SDK. The call `stream.try_next().await?` yields `Some(event)` for each event, so a `while let` loop runs until the stream ends and then exits by itself. The stream is bound with `let mut stream`.

```rust
let mut stream = client.messages().create_stream(params).accumulate().await?;
while let Some(event) = stream.try_next().await? {
    if let Some(text) = event.text_delta() {
        print!("{text}");
    }
}
```

The loop can finish in two ways. A normal end lets execution continue below the closing brace. A failure is propagated by the `?`, and an API error partway through the watering advice is `anthropic::StreamError::Event`, which the SDK does not retry.